**Q: Our SIEM rules fire on an event's own timestamp. For Security posture changes from the Compliance API, is `created_at` the only time I can alert on?**

No. You can base the alert on the time your integration stored the activity instead of its `created_at`.

The two times can differ. For an `org_security_control_attestation_updated` activity with `action` set to `attested`, `created_at` is when the person attested to the control. The activity can become queryable in the Compliance API Activity Feed later than the usual 1-minute indexing lag, so your look-back re-read may store it when `created_at` is well in the past. A rule that looks only for recent `created_at` values could overlook it. Anthropic's documentation covers alerting on stored time under "Detect changes in Security posture."